**Q: law-student plugin, cold-start interview: what's Part 0, and where do its answers go?**

Part 0 is the pair of quick questions that comes before the interview turns to how you study. In the cold-start-interview skill of the law-student plugin (Anthropic's claude-for-legal repository), the first question asks who is using the plugin and the second covers what is connected, meaning document storage connectors. According to the skill, these "shape how the plugin works, not what it can do." Claude is told to write the answers to the plugin config, at `~/.claude/plugins/config/claude-for-legal/law-student/CLAUDE.md`, under two headings:

```
## Who's using this
## Available integrations
```